Felix does bioinformatics on a Linux workstation, and his reference datasets live on the lab's file server. He listed the server's `/net/<host>` automount path under `permissions.additionalDirectories` in a Claude Code settings file, but sessions launched from his home project start without that directory.

Claude Code v2.1.257 and later don't add network paths as working directories. An automount path counts as one unless Claude Code was launched from a directory under that host's automount. On macOS or Linux, the fix is to mount the share at a local path and add that local path instead of the network one.

Felix also cleans up his configuration. A network path listed in `permissions.additionalDirectories` should be removed from the settings file that lists it, so he deletes the `/net/<host>` entry and adds the local mount path as his extra directory.